**Key details returned by an EFS customer, by cloud**

Key details are the values that a customer sends back to the platform after creating their own key for Enterprise Frontier Safeguards (EFS) on Claude Platform. The platform uses them to register the key with Anthropic. What they consist of depends on where the key lives:

- **AWS KMS:** the key's ARN.
- **Google Cloud KMS:** the key's full resource name.
- **Azure Key Vault:** the vault URI, the key name and the tenant ID.